Right after an agent swaps its early history for a paragraph-long recap, the next Claude API request may come back with a 400 error. The recent turns were left untouched, but their thinking originally came after messages that the agent's code has now discarded. Unless that thinking is deleted or the request sends the beta option `"drop_block"`, it can't pass on Claude models with preserved thinking. The test it fails, triggered by changes to content ahead of a thinking block, is called the prefix check.